A marketing agency's managing partner sees that Claude spending fell sharply and wants to be told whether to worry. In analytics chat, the Enterprise plan feature that answers usage questions for people with analytics dashboard permissions, the inline chart is the answer. Claude's summary below it calls out the direction and magnitude of a change, in wording like "spend dropped roughly 40% starting March 12." Claude won't judge there whether a number is good or bad for the organization. What the partner can do instead is ask for a comparison against a prior period, for instance by following up with "now compare that to last month." The judgment about whether the drop matters to the agency stays with him.